**Q: I'm an Admin in our claude.ai organization, so I should be able to configure Inference hooks, right? I assumed Admin covered every org setting.**

The Admin role isn't enough. Configuring Inference hooks, the feature that sends prompts and tool calls to your AI security server for an allow or deny verdict, requires the `organization:manage` permission in claude.ai. Only two roles hold that permission: Owner and Primary owner. Someone with one of those roles has to do the setup. Check your organization type as well, because Inference hooks are available only to Claude Enterprise organizations.